Pre-warming the Claude prompt cache with `max_tokens: 0` is not free, even though no output tokens are billed. If the prompt prefix is absent from the cache, the call is charged for a cache write on the same terms as an ordinary request. To verify that the write took place, a developer inspects the response field `usage.cache_creation_input_tokens`.